Customers of a flat-pack furniture maker get assembly help from an agent that remembers common mistakes. The developer is building it on Claude Managed Agents on Amazon Bedrock and has borrowed a colleague's Terraform files, which were written for the Claude API and use `anthropic_beta_agent` and `anthropic_beta_memory_store`.

Those files need different type names. On Claude Managed Agents on Amazon Bedrock, the Anthropic Terraform provider offers three resources, each with its data source:

* `anthropic_beta_bedrock_agent` for the agent
* `anthropic_beta_bedrock_memory_store` for a memory store
* `anthropic_beta_bedrock_memory` for a memory

Like every `beta_` type in the provider, these call a beta API.

The provider block changes meaning too. On this platform, `workspace_id` names an Amazon Bedrock project, so the developer replaces the colleague's value with one that identifies her own Bedrock project.